**Claude Tag and the slow revenue dashboard**

Claude Tag was asked by an Anthropic data team member, in a Slack thread, why a revenue dashboard was taking a few minutes longer than usual to load. Claude found that query results weren't being cached and that a bug was slowing how results reached the page. After being notified, the dashboard owner asked which other dashboards had slowed, and dozens had the same caching error. Claude wrote the caching fix and the data team member reviewed it. The team's August 13, 2026 article says all impacted dashboards were at full capacity in less than an hour.